Some calls in Claude Code cannot be matched against the deny rules in managed settings. For an organization under HIPAA, such a call is refused when it comes from a person's mod, a built-in mod or a settings `mcp_tool` hook not known to be the organization's. The `hipaa-default` mod does this with `unread-ceiling`, on `tool.check` events that have `isCeilingUnread` set. File and process calls from a person's mod arrive at `tool.check` with `op` set and face both that rule and `blocked-tool`; the rule that refuses them is `direct-call`.